Tomás, a data engineer, read about a collection of plugins on a blog and tried to add it on his work laptop. In Claude Code he typed:

```
/plugin marketplace add https://example.com/other-marketplace.git
```

The command failed with a message containing `is blocked by enterprise policy`, and he assumed the URL was broken.

The URL isn't the cause. His administrator set a `strictKnownMarketplaces` allowlist in Claude Code's managed settings, the policy that every machine in the organization reads. A marketplace is a catalog of plugins, and on a machine with that allowlist, adding any marketplace source outside the list fails in this way. The same message goes on to list the allowed sources, so Tomás can see which marketplaces he can use. For this one to work, his administrator would have to add an entry to `strictKnownMarketplaces` that matches its source.